**`starting_at` and `ending_at` in the Claude for Government Analytics API**

`starting_at` is required in the Analytics API (beta) and sets the start of the range. It is an RFC 3339 timestamp with a UTC offset, such as `2026-10-01T00:00:00Z`, and it can't be before July 1, 2026, or more than 365 days ago. `ending_at` sets the end, which isn't included, and can be at most 31 days after `starting_at`. Left out, it becomes the current time or 31 days after `starting_at`, whichever is earlier. A request that uses `time_bucket_width` (daily or hourly rows) must include `ending_at`.

```
starting_at=2026-10-01T00:00:00Z&ending_at=2026-11-01T00:00:00Z
```